Adding a command to the **Blocked shell commands** list in Claude for Government does not stop Claude from typing it into the Code tab's terminal in Claude Desktop. An administrator who wants control over those terminal commands regardless of the user's permission mode, or who wants a prompt before Claude's shell tool runs, should use the **Require approval for each command** sub-setting on the **Shell commands** card.